Employees adopting Claude Cowork need to know exactly where to go when something breaks or when they want access or more usage. Anthropic advises admins to go live with clear escalation paths and to route issues through the IT helpdesk, apart from general claude.ai support where possible. For everyday help, peer advocates known as champions should be present every day of the first month in a dedicated channel and join weekly office hours. Teams that built useful skills or plugins show them at monthly user groups. Together these make up the rollout's internal support channels.